**License missing (Claude plugin directory)**

**License missing** is a blocking finding that validation in the developer portal reports for a plugin submitted to the Claude plugin directory without a license. Either of two changes clears it: adding a `LICENSE` file to the plugin folder, or setting `license` in `plugin.json`, the plugin's manifest. The directory requires a license before it lists any plugin, so the finding has to be fixed before submitting.